When an agent on Claude Managed Agents (beta) installs dependencies during a session, the narrower way to permit it is to name just the required registry hosts in the `limited` environment's `allowed_hosts`. Packages listed in the environment's `packages` setting are a different case: they need the package manager switch set to `true`. That switch is `allow_package_managers`, and without a `packages` list it should stay `false`.